A first-grade teacher plans to ask one question aloud on the carpet and does not want it printed on the worksheet. For a later task, she wants children to see the instruction above the picture they work from.

The `k12-lesson-plan-creation` skill in anthropics/k12-teacher-skills covers both through faceted keys in `lesson.json`. A faceted key is an entry in the `shared` registry with separate parts for each audience:

```
{teacher: …, student: … or null, stimulus?: block[]}
```

On a student page, the `student` facet renders first, followed by any `stimulus` blocks, and nothing else appears. Students read the task, then the material it works on, and the teacher facet stays off their page. Setting `student` to `null` means nothing prints there. That is how oral or teacher-led tasks, like her carpet question, stay off the worksheet.